`permissionMode`, `hooks`, `mcpServers`, and `initialPrompt` are four fields that an agent file in `.claude/agents/` can set and that Claude Code ignores in plugin agents, meaning agents provided by a plugin. This affects the cleanup after you convert a project's `.claude/` setup into a plugin. An agent file that sets any of the four should stay in `.claude/agents/` instead of being deleted with the other skill, agent, and command files you copied.